`source`, `model`, and `messages` tell an AI security server where an Inference hooks request came from and what it contains. In the prompt frame, `source.application` is the Claude product and `source.client` is the kind of app. `model` is the public model identifier, or null when it isn't available. `messages` is the transcript up to the current model call. Inference hooks are for Claude Enterprise organizations only.

```json
"source": {
  "application": "claude-ai",
  "client": "web"
},
"model": "claude-sonnet-4-5"
```